**My Claude message batch was created without complaint, then every single request came back `errored`. Wouldn't a bad user profile ID have been caught at creation?**

Only a badly formatted one would. Unless the workspace has a user profile attached, creating a batch with Message Batches checks nothing about the ID except its format. A well-formed `uprof_` ID that would fail the rest of the check, such as one from a different organization, still produces a batch. Each request in it then fails with an `errored` result that contains an `invalid_request_error`.

The batch's `anthropic-user-profile-id` header applies to every request in the batch, which is why they all fail together. Look at the results for that error type, since successful creation doesn't confirm that the ID is valid.